Nadia, a product analyst at a logistics company, asked Claude Code to read an artifact she had been working on. Her laptop sends traffic through the office proxy, and this line came back:

```text
artifact content fetch failed (proxy refused the connection: HTTP 407)
```

A colleague on another floor saw a differently worded version:

```text
the proxy refused the connection to the artifact's content host (HTTP 502)
```

Both messages come from the same situation. Claude Code prints them when Claude reads an artifact through the proxy named in `HTTPS_PROXY` or a related proxy variable, and that proxy declines to open a tunnel to the host serving the artifact's content. The number at the end is the proxy's HTTP status, and each status calls for its own fix. This wording arrived in v2.1.238; older versions reported a generic network error.